The `beta` namespace of the Python SDK holds the call that starts a session in Claude Managed Agents, which is a beta feature. Its full path is `client.beta.sessions.create`. For an agent built in the Claude Console, `agent` receives the agent ID and `environment_id` receives the environment ID, both copied from Console, while `title` sets the session's title.

```python
session = client.beta.sessions.create(
    agent="agent_01J8XkN5uT3vHpLqRfWdY2",
    environment_id="env_01K2mPsT7hNwR4jXuLvCqD8",
    title="My first session",
)
```